# Decision guide: what to do with a finished Claude whiteboard

A board in Claude Whiteboards, the beta shared board on Pro, Max, Ultra, Team, and Enterprise plans, is most useful while the final shape of the work is still unknown, as in launch planning, weighing options, or a retro. Once the thinking is done, choose the next step by what you need.

**You need a written deliverable or slides.** Ask Claude to turn the board into a doc or deck. "Turn this board into a project plan" is one such request.

**The work continues in another tool.** Use "Send to." A board can go to Lucid, Miro, or Zoho Vani, and more destinations are being added over time.

**You want a file.** Click "Share," go to "Export," and choose PNG. This path runs in one direction, because a board can't be imported from a file. Pictures and videos can be added to a board.

**Other people should work on the board itself.** Open the board and click "Share" to bring them in. Someone outside your organization can join when you invite them by email. On Team and Enterprise plans, that requires the setting "Email invitations outside your organization" to be on in Organization settings > Artifacts.

| Goal | Action |
|---|---|
| Doc or deck | Ask Claude |
| Lucid, Miro, Zoho Vani | "Send to" |
| Image file | "Share," then "Export," then PNG |
| Collaborators on the board | "Share" |